`auto` is a Claude Code permission mode that lets Claude run everything on your computer without asking, subject to background safety checks. A classifier model reviews actions instead of you, and some actions skip the classifier. The mode is best for long tasks and for reducing prompt fatigue. Certain actions still aren't auto-approved in any mode, `auto` included, such as tools that require user interaction.